An analytics lead proposes merging two tables that were gathered at different times for different reasons, and asks the legal team whether a privacy review is worthwhile if no law turns out to demand one.

The pia-generation skill in Anthropic's claude-for-legal privacy-legal plugin lists five strong indicators that a Privacy Impact Assessment (PIA) is worth doing even if it is not strictly mandatory:

- New technology or novel use of existing technology
- Children's data
- Combining datasets that weren't collected together
- Data that could enable discrimination
- Processing that users wouldn't expect

His proposal matches the third item. The list sits beyond statutory mandates, but the skill doesn't assume these situations are always optional. It tells Claude to research whether any of them independently triggers a mandatory assessment under the applicable regime.